Chats and artifacts stored inside a Claude project disappear together with that project once its retention period ends. The removal is permanent. This applies to organizations on the Claude Enterprise plan whose Primary Owner or Owner has set a retention period using custom data retention controls. Where no custom period has been set, projects and their contents are retained indefinitely.